The Ramp Q&A in Office Hours with Boris Cherny, titled "Building for the model that doesn't exist yet," opens with a claim about who starts agent work at the company: automations now kick off more agent sessions at Ramp than humans do. No counts or percentages accompany the statement. The conversation that follows features Boris Cherny, creator of Claude Code at Anthropic, with Ramp CTO Rahul Sengottuvelu and Staff Software Engineer Austin Ray.